**How does the ai-governance-legal cold-start interview know whether to start, resume or skip?**

The cold-start-interview skill in Anthropic's claude-for-legal repository reads the plugin's config file, `~/.claude/plugins/config/claude-for-legal/ai-governance-legal/CLAUDE.md`, and acts on its state.

- If the file does not exist, the interview starts.
- If it contains `<!-- SETUP PAUSED AT: -->`, the skill greets the user and offers to resume from that section.
- If it has `[PLACEHOLDER]` markers but no pause comment, the template was never completed, so the skill offers to start fresh or resume where the placeholders begin.
- If it is populated, with no placeholders and no pause comment, the plugin counts as configured and the skill skips unless `--redo` is given.